**Q: We've been putting off switching our Zoom app to granular scopes because I figured it means another review, and that every existing user's token flips to the new scopes right away. Is that how it goes?**

Neither worry holds, according to the zoom-oauth skill in the Zoom plugin. No review is needed as long as the app is only migrating from classic (legacy) scopes to granular (fine-grained) scopes, or only reducing its scopes. Existing user tokens don't switch immediately either: they continue with their classic scope values until those users re-authorize. New users get granular scopes after the migration. For a while, then, the app can have existing users on classic values and new users on granular ones.